**Computer use and its trust boundary**

Computer use in Claude Code operates on your actual desktop, with access to whichever apps you approve. That sets it apart from the sandboxed Bash tool, which isolates filesystem and network access. Claude checks each action and flags potential prompt injection from on-screen content, yet the trust boundary still differs from the sandbox's. Best practices are in the computer use safety guide at https://support.claude.com/en/articles/14128542. In the CLI, the feature requires macOS 14 or later and is offered on Pro, Max, and Ultra plans, and in public beta on Team and Enterprise.